**Q: I figured I have to create a dedicated token before the Claude job can call GitLab's API. True?**

Creating one isn't required. For GitLab API operations, a Claude Code GitLab CI/CD job (the integration is in beta) uses `CI_JOB_TOKEN` by default.

The alternative is a Project Access Token (PAT). If you go that way, create it with the `api` scope and store it as a masked CI/CD variable named `GITLAB_ACCESS_TOKEN`. These credentials are for talking to GitLab. Access to the model provider is configured separately, for example through a masked `ANTHROPIC_API_KEY` variable when you use the Claude API.